**Q: I'm about to push Claude Code managed settings to some laptops so their sessions are kept. The developers also sign in to our Enterprise Admin Console from Claude Code. Will the console settings still apply?**

They apply only if you add one more key. On devices with Claude Desktop on third-party (3P) where developers sign in to the Enterprise Admin Console from Claude Code, the Claude Code managed settings that you deploy must also set `forceLoginOrgUUID` to your organization's ID. Without it, Claude Code ignores your console settings on those devices.

Deploy `forceLoginOrgUUID` together with the other changes for keeping sessions: `cleanupPeriodDays` set to `36500`, and, where a device has no Claude Code managed settings yet, `parentSettingsBehavior` set to `"merge"`.